Mateo helps run IT at a design agency on a Claude Team plan. His plugins sit in a public project on gitlab.com, and he wants everyone at the agency to get them in Claude. He is a regular member of the Claude organization.

A GitLab-synced plugin marketplace fits: it distributes plugins from a GitLab repository to a Team or Enterprise organization, and it is in beta. Mateo has two prerequisites to meet. Adding a GitLab configuration, the saved hostname and access token that Claude uses to read the project, requires the Owner or Primary Owner role, so someone with one of those roles has to do it. On gitlab.com, the marketplace project must also be private or internal, which rules out his public project as it stands. The visibility rule differs for a self-managed GitLab instance, where any visibility works.